A live sports commentary bot feeds score updates to Claude as `{"role": "system", ...}` entries in `messages`. Its Python code drops each update wherever the conversation happens to be: sometimes at the very start, sometimes between two fan questions.

The Claude API restricts where these mid-conversation system messages may sit, on the models that support them. What comes before must be a user message, or an `assistant` message that ends in server-tool use. What comes after must be an `assistant` turn or nothing at all, meaning the entry is last. It can never be `messages[0]`.

```python
messages = [
    {"role": "user", "content": "Who is winning?"},
    {"role": "system", "content": "Score update: home 2, away 1."},
    {"role": "assistant", "content": "The home side leads 2-1."},
    {"role": "user", "content": "Who scored last?"},
]
```

Both of the bot's habits break these rules. The fix is to place each update directly after the fan's latest message.